**Someone got blocked from signing in from the office and I suspect our allowed IP list changed. Which events should I pull?**

The Compliance API tracks changes to an organization's IP restrictions, meaning its IP allowlist, with three activity types in the feed at `GET /v1/compliance/activities`. An addition appears as `org_ip_restriction_created`, a change as `org_ip_restriction_updated`, and a removal as `org_ip_restriction_deleted`. The `activity_types[]` query parameter accepts an array, so one request can ask for all three:

```
GET /v1/compliance/activities?activity_types[]=org_ip_restriction_created&activity_types[]=org_ip_restriction_updated&activity_types[]=org_ip_restriction_deleted
```

That filter cannot be combined with `exclude_activity_types[]`. Each activity also has an `actor` field.